# Decision guide: handling policy declines in the beta Claude Messages API

The beta Claude Messages API (`POST /v1/messages`) offers several ways to respond when the requested model declines for policy reasons.

**You want the server to retry, and you want to pick the models.** Set `fallbacks` to an array. This is an opt-in server-side retry on substitute models, tried in order: when the first entry also declines, the second gets its turn, and so on. Every entry names a `model` and may carry its own `max_tokens`, `output_config`, `speed` and `thinking`. An entry's `max_tokens` replaces the request's value for that attempt, while an omitted or `null` one inherits it. Some models don't support fallbacks, and a list sent to one of them returns a 400 error.

```json
{"fallbacks": [{"model": "<first-substitute>", "max_tokens": 4096}, {"model": "<second-substitute>"}]}
```

**You want the server to retry, and you don't need to pick.** Set `"fallbacks": "default"` to request the requested model's server-defined default fallback configuration. On a model without fallback support, the request runs on that model alone, so a decline stays a decline.

**You want to retry yourself.** Resend on an eligible fallback model with the `fallback_credit_token` from the refusal's `stop_details`. Its object form, which needs `anthropic-beta: fallback-credit-2026-07-01`, has a `mode`:

| `mode` | When redemption fails |
|---|---|
| `strict` (default) | The API returns a 400 and doesn't serve the retry. |
| `best_effort` | The retry is served at normal price, and `usage.fallback_credit` reports the outcome. |

Pick one route per request. Combining `fallback_credit_token` with `fallbacks` is a hard failure in both modes, and so is a malformed token.